# Walkthrough: one refactoring session on Claude Code 1.0.117

On September 19, 2025, Marco updated Claude Code to 1.0.117 and set out to rename a configuration key across a web project.

He opened `/model` first and chose Opus Plan Mode. That setting, available since 1.0.77 (August 14, 2025), used Opus only while in plan mode and Sonnet at all other times, so the planning and the editing went to different models.

The project's dev server had to stay up during the work. When its Bash command started, Marco pressed Ctrl-b, the background command shortcut from 1.0.71 (August 7, 2025). The server moved to the background and Claude kept working. The shortcut applied to any Bash command and was equally suited to tailing logs.

For the rename itself he worked in acceptEdits mode. The release he had just installed added `sed` to the commands that were auto-allowed in that mode, so `sed` substitutions were permitted automatically there.

Midway through he had a quick question that did not call for thinking mode. He typed `/t` in the prompt, which 1.0.115 (September 16, 2025) had introduced as a way to disable thinking mode temporarily.

Late in the session he suspected a context problem and ran `/context`. The command had been added in 1.0.86 (August 22, 2025) so that users could debug context issues themselves. Had he been on Bedrock or Vertex, he would have needed 1.0.126 (September 26, 2025), which enabled the command on those platforms.